A QA engineer named Hana files a bug: the "available actions" panel in her company's AI writing app shows five entries while the server behind it currently offers seven. Restarting the app fixes the mismatch until the next change.

The app is a Model Context Protocol (MCP) host, and the MCP client inside it holds a stale picture of its server. Consistency is one purpose of MCP's notification system, which helps clients keep their view of available server capabilities up to date. In protocol version 2026-07-28, notifications are opt-in. The client sends `subscriptions/listen` asking for `"toolsListChanged": true`, the server replies with `notifications/subscriptions/acknowledged`, and later changes arrive as `notifications/tools/list_changed`. On each one, the client typically calls `tools/list`. The server must have declared `"listChanged": true` in its tools capability. Notifications can be missed, so the fix also includes periodic polling.